**Activate External Storage on Claude Platform on AWS**

On Claude Platform on AWS, the beta Activate External Storage method is called on a regional host with a request that curl signs through `--aws-sigv4`, using AWS credentials. The request also sends a session token and the `anthropic-workspace-id` header:

```bash
curl https://aws-external-anthropic.$AWS_REGION.api.aws/v1/organizations/external_storage/$EXTERNAL_STORAGE_ID/activate \
    -X POST \
    -H 'anthropic-version: 2026-10-21' \
    -H 'anthropic-beta: efs-2026-10-01' \
    --aws-sigv4 "aws:amz:$AWS_REGION:aws-external-anthropic" \
    --user "$AWS_ACCESS_KEY_ID:$AWS_SECRET_ACCESS_KEY" \
    -H "x-amz-security-token: $AWS_SESSION_TOKEN" \
    -H "anthropic-workspace-id: $ANTHROPIC_AWS_WORKSPACE_ID"
```

The method verifies pending External Storage, a bucket in the organization's own cloud account. For storage whose `provider_config.type` is `aws`, the ID on this platform is the bucket ARN.